Kiosk software for a chain of garden centers ships only twice a year, because each update means visiting stores. The plant-advice screen calls `claude-opus-4-5-20251101` on the Claude API, and the next rollout is penciled in for March 2027. The developer checks whether that pinned model will last until then.

It isn't scheduled to. On November 23, 2026, Anthropic announced the deprecation of Claude Opus 4.5, covering both `claude-opus-4-5-20251101` and `claude-opus-4-5`, with retirement on the Claude API scheduled for January 22, 2027. Swapping one of those IDs for the other gains nothing. The recommended migration was to Claude Opus 5.5.

The developer moves the rollout ahead of January 22, 2027. That date is for the Claude API. For other platforms, Model deprecations lists the dates that apply.